Seeing the same `jti` twice is no reason for an MCP server or gateway to refuse an agent token from self-hosted Claude Managed Agents. `jti` is a claim in that token, a short-lived JWT naming the agent. The server signs one token per tool listing or tool call, and a single listing or call can take several requests, all carrying that token. A second rule applies to gateways: they call each tool with their own credential and never pass the agent token on.